**How to delete a Zoom user through the REST API**

Removing a Zoom user takes one request in the partner-built Zoom plugin's guide to chaining user creation with meeting creation. The method is DELETE, the URL is `https://api.zoom.us/v2/users/{userId}` with the query parameter `action=delete`, and authentication is a bearer access token in the `Authorization` header. The guide sends the request with axios and wraps it in a function that takes a user ID and an access token, named `deleteUser`.

```javascript
await axios.delete(
  `https://api.zoom.us/v2/users/${userId}?action=delete`,
  {
    headers: { 'Authorization': `Bearer ${accessToken}` }
  }
);
```